**What fields should I expect on each work item that comes back from `GET /v1/environments/{environment_id}/work`?**

Anthropic's example response for the Claude API's beta List Work Items endpoint shows thirteen fields on a work item, which is a `BetaSelfHostedWork` object inside the response's `data` array:

- `id`
- `acknowledged_at`
- `created_at`
- `data`
- `environment_id`
- `latest_heartbeat_at`
- `metadata`
- `secret`
- `started_at`
- `state`
- `stop_requested_at`
- `stopped_at`
- `type`

Watch for the repeated name: the list response has a top-level `data` array of items, and each item has its own `data` field, which is an object in the example. The `metadata` field is an object there too.